**I've only got one GPU for my Binder Gauntlet campaign. Can I overlap steps to save time, or am I stuck watching a progress bar?**

You can overlap CPU work with GPU work, but not GPU steps with each other. The step catalogue for Binder Gauntlet, the de novo miniprotein binder guide in Anthropic's anthropics/life-sciences repository, advises that a single-GPU machine run one GPU step at a time. GPU steps include backbone generation, sequence design, complex re-prediction and the final held-out-predictor pass. While one of those is running, do the tasks that need only a CPU: read the results from earlier steps, run the `binder-gauntlet` skill's checks, and work on the report.